**Keeping money movement out of an agent's reach**

Consider a Claude agent that reads invoices and prepares what is owed, while staff handle the actual release of funds. The way to build it is through its tool list: leave out anything capable of moving money, and include a tool whose job is to file a payment request or place it in a queue for a person to release. Prompt wording guides Claude without enforcing anything, so the tools matter here. Anthropic recommends this arrangement for the case in which the agent must never pay.